Kofi's chat server crashes only sometimes when Claude's reply fails. An error halfway through a conversation gets logged and the chat carries on, yet an error on the final reply raises an unhandled exception.

That pattern matches how the TypeScript Agent SDK handles streaming input, where an async generator supplies the `prompt`. Each response ends with a result message. When the last response ends in an error result, the loop over `query()` yields that result and then throws. An error result for an earlier response doesn't throw while the generator still has messages to send.

He wraps the loop, with `messages()` as his generator:

```typescript
try {
  for await (const message of query({ prompt: messages() })) {
    if (message.type === "result") {
      console.log(message.subtype);
    }
  }
} catch (error) {
  console.error(error);
}
```